**What comes back after changing a workspace member's role**

After a Claude API request sets a user's role to `workspace_admin`, a response with HTTP status 200 can look like this:

```json
{
  "type": "workspace_member",
  "user_id": "user_01WxYzAbCdEfGhJkMnPqRsTu",
  "workspace_id": "wrkspc_01AbCdEfGhJkLmNpQrStUvWx",
  "workspace_role": "workspace_admin"
}
```

The example shows the user's ID, the workspace's ID and the role together with a `type` of `"workspace_member"`. This is the `WorkspaceMember` object, the return type of the Update Workspace Member endpoint.